**I turned on sensitive topics in Claude's memory, so it should store my passport number if I say "remember this," correct?**

No. Certain information is kept out of Claude's memory entirely, and asking directly doesn't change that. The excluded categories include government ID numbers, criminal history, financial account numbers and immigration status.

The Include sensitive topics in memory setting covers a different group of subjects, such as health, religious beliefs and politics, which Claude skips by default but can save once you opt in. The never-saved categories have no such opt-in. When Claude can't save something for this reason, it tells you so.